A football club's analytics assistant has one slow custom tool that tags events in match footage. It uses async tools on the Claude Messages API: the app marks the call `"running"` and sends the tags minutes later. Now the analysts want Claude to reach their scouting system through the MCP connector, and the developer plans to add it to the request and leave the loop alone.

The loop needs changes as well. An application that combines async tools with server tools, the MCP connector or programmatic tool calling has to add the cases for requests that have server tools. One such situation is ending a running call early when the last response has a server tool call or an MCP connector call with no result.

Anthropic's sample Python loop doesn't include these cases. The programs in the tutorial "Build an async tool loop" leave them out too, in every language.